**When a calendar entry needs no design**

No Canva design is made for an email in a campaign calendar built with Anthropic's small-business plugin. The content is text only: a subject line, a preheader and a body, all drafted inline as plain prose by Claude during Stage 3, the same stage that produces social captions. An entry of this kind can be recognized by "Email (text)" in the calendar's asset type column. This is how the plugin's canva-creator skill handles email rows.